**Q: Reviewing a pull request that uses `HttpResponseFor<Message>`, and I've never seen that class. What can you call on it, and what types come back?**

`HttpResponseFor<Message>` lives in the `com.anthropic.core.http` package. The Anthropic Java SDK returns it when a Messages call is prefixed with `withRawResponse()`, which exposes the HTTP layer of a Claude API response. Three methods are worth checking in your review:

- `statusCode()` returns the HTTP status as an `int`.
- `headers()` returns a `Headers` object, from the same package.
- `parse()` deserializes the body into the typed `Message`, for code that still needs it.

```java
HttpResponseFor<Message> raw =
    client.messages().withRawResponse().create(params);

int statusCode = raw.statusCode();
Headers headers = raw.headers();
Message parsedMessage = raw.parse();
```